`list_bank_accounts` is the Zoho Books tool that the business-pulse skill in Anthropic's Small Business plugin uses for the cash or bank balance. It is called with `filter_by=Status.Active`, and Claude sums `current_balance` across bank and cash accounts. The field `bcy_balance` holds the same figure in base currency. Because there is no history endpoint, the week-over-week delta either relies on the figure stored from the prior pulse report or is omitted.